An Android developer named Tomasz has written Kotlin functions that connect to a tool server and chat with Claude, but nothing yet starts them. He also wants the program to refuse to launch when someone forgets the key or the server location.

The `main` function of the Kotlin tutorial client for the Model Context Protocol (MCP) is the pattern to copy. It runs inside `runBlocking` and makes two checks with `require`: a server path must be passed as an argument, and `ANTHROPIC_API_KEY`, read through `System.getenv`, must be neither missing nor blank. It then builds the tutorial's `MCPClient` class with the key and, within `client.use`, connects to the server named by the first argument and starts the chat loop.

```kotlin
fun main(args: Array<String>) = runBlocking {
    require(args.isNotEmpty()) { "Usage: java -jar <path> <path_to_server_script>" }

    val apiKey = System.getenv("ANTHROPIC_API_KEY")
    require(!apiKey.isNullOrBlank()) { "ANTHROPIC_API_KEY environment variable is not set" }

    val client = MCPClient(apiKey)
    client.use {
        client.connectToServer(args.first())
        client.chatLoop()
    }
}
```